A veterinary clinic chain's appointment-follow-up agent, built on Claude Managed Agents, started returning a 400 error, so its developer wrapped session creation in a retry loop. Every retry fails with the same code:

```
workspace_human_review_disabled
```

The cause is a workspace setting. Anthropic Human Review, in which a small Anthropic team can review what automated safety monitoring finds, is off in this workspace, and the workspace doesn't meet the conditions for running sessions with review off. In that state, creating a session or sending one a message usually returns this 400 error. The error isn't guaranteed, though: in some workspaces the request succeeds, and the session fails only when it runs.

The developer removes the retry loop and moves the agent to a Claude Platform workspace that has Anthropic Human Review on, which avoids these limits.